An organization that has enabled HIPAA for chat only doesn't have a HIPAA configuration in the sense that the Cowork (local mode) setup uses. That setup, for local Cowork sessions in Claude Desktop, uses "the HIPAA configuration" for two possibilities. One is the unified HIPAA configuration on Claude Enterprise plans. The other, which some organizations have in its place, is the earlier HIPAA configuration for Claude Code (local mode) and Cowork (local mode).